The contact card is the output format of the Apollo plugin's enrich-lead skill, which tells Claude to follow this template exactly. It opens with the bold full name and title, then a company line, then a Field/Detail table:

```
**[Full Name]** | [Title]
[Company Name] · [Industry] · [Employee Count] employees

| Field | Detail |
|---|---|
| Email (work) | ... |
| Email (personal) | ... (if revealed) |
| Phone (direct) | ... |
| Phone (mobile) | ... |
| Phone (corporate) | ... |
| Location | City, State, Country |
| LinkedIn | URL |
| Company Domain | ... |
| Company Revenue | Range |
| Company Funding | Total raised |
| Company HQ | Location |
```